The `audience` field of an Anthropic federation rule must equal the `aud` claim of the Microsoft Entra token exactly, and this match is always required. In a v2.0 token used for Claude API Workload Identity Federation, `aud` holds the client ID of the app registration that represents the Claude API audience. That is the `<APP_ID>` GUID obtained when the registration was created.